**Offering your product to other Claude users**

Yuki is a developer at a small company that makes scheduling software. Customers keep writing to ask whether they can use the product from inside Claude. She wants to build something that strangers can find and use, not just a setup for herself.

Build for Claude is the path for anyone who wants to build a plugin or connector for other people. A connector gives Claude access to tools and data. A plugin is a shareable package that bundles skills, connectors, and more for chat, Cowork, and Claude Code. Through Build for Claude, Yuki builds a plugin that people use inside Claude and lists it in Anthropic's directory. This is distinct from Claude Platform, where developers manage their API access, usage, and billing.